# Comparing the Three Academy Enrollment Types in the Claude API

The Claude API's reference for Academy Enrollments, which concern organization members and their Claude Academy courses, defines three types with similar names: `AcademyEnrollment`, `AcademyEnrollmentActor` and `AcademyEnrollmentStatus`. They differ in kind and in how many variants they allow. A variant here is one of the concrete types that a broader type name can stand for.

| Type | How it is defined | Variants |
|---|---|---|
| `AcademyEnrollment` | An object | Not defined through variants |
| `AcademyEnrollmentActor` | Equal to `AcademyEnrollmentUserActor` | One |
| `AcademyEnrollmentStatus` | A choice among status types | Four |

`AcademyEnrollment` is the record itself. The reference describes it as "One member's record in one Claude Academy course."

The actor type has the shortest definition, with a single listed variant:

```
AcademyEnrollmentActor = AcademyEnrollmentUserActor
```

The status type offers the most alternatives:

```
AcademyEnrollmentStatus = AcademyEnrollmentEnrolledStatus or AcademyEnrollmentInProgressStatus or AcademyEnrollmentCompletedStatus or AcademyEnrollmentWithdrawnStatus
```

Those four names correspond to enrolled, in progress, completed and withdrawn. The contrast between the two definitions is one of count. An `AcademyEnrollmentActor` has only the user actor form listed, while an `AcademyEnrollmentStatus` can be any one of four forms. All of the variant names begin with the same `AcademyEnrollment` prefix, and the ending tells them apart: the actor variant ends in `Actor`, and each of the four status variants ends in `Status`.